**Q: I copied the Python orchestrator-workers code and can't find `llm_call` or `extract_xml` in the `anthropic` package. Where do they come from, and where do I pass my key?**

They come from `util.py`, the helper module that the Claude Cookbook orchestrator-workers recipe (December 19, 2024) imports:

```python
from util import extract_xml, llm_call
```

`llm_call(prompt, system_prompt="", model="claude-sonnet-5-5")` sends a prompt to Claude and returns the text response. `extract_xml(text, tag)` pulls the content out of XML tags using regex, which is how the recipe reads structured output from the orchestrator and workers. Neither function takes a key argument. The utilities handle authentication by reading `ANTHROPIC_API_KEY` from the environment, so set that variable before running the code.